Improving a software factory with every run is the goal described under "Continuously improve" in one Claude Marketplace listing, where a factory means orchestrated agents that automate engineering work. The tools offered for this are built in: scorers, observability and self-improvement agents. The claim comes from the listing for Warp, which is filed under Agentic Infrastructure and labeled "Powered by Claude".